**Our error handler files a ticket automatically when a Managed Agents session fails. Can the link land on the exact event instead of the top of the session?**

It can. Take the session's URL in the Console and append the `event` query parameter with the event's ID:

```
?event={event_id}
```

The link then opens the Claude Managed Agents session viewer at that specific event. Every persisted event carries an `id`, so your handler has the value to substitute for `{event_id}`. Deep links like this are handy in error reports, next to the Console link for the session. Keep in mind that the viewer is available to Developers and Admins only, so the ticket's reader needs one of those roles.